Before each coding session on a bird-sighting journal app, the developer pastes pages of Claude API reference text into the chat so that Claude writes current calls. The backend and a helper service use different programming languages, which doubles the pasting.

The Claude API skill removes that ritual. Released on April 29, 2026, it is an open-source Agent Skill that gives Claude up-to-date reference material for building on the Messages API and on Claude Managed Agents, Anthropic's fully managed agent harness. It covers eight languages.

There are two ways to get it. It shipped bundled with Claude Code, so a developer working there already has it. It is also available in the `anthropics/skills` GitHub repository under `skills/claude-api`:

```
https://github.com/anthropics/skills/tree/main/skills/claude-api
```